**Execution semantics during an eval loop**

Execution semantics are the ways a serving platform or harness actually runs eval cases, including environment reuse, batching and defaults. Should they change partway through hill-climbing a Claude-powered app, the rounds can no longer be compared with one another. There are two defenses. First, pin the eval runner and its dependencies for the entire loop. Second, confirm from run artifacts that the semantics the eval relies on, such as one environment per case, really hold, and do not simply assume so.